The connect form for the Claude Tag Jira & Confluence connector takes three values when **Use an API token** is selected: the email address of Claude's dedicated Atlassian account, the API token created in Atlassian, and the hostname of the organization's own site, such as `your-domain.atlassian.net`. Clicking **Connect** saves the connector. Claude sends the token to that site and nowhere else. If this is the first credential for the service on the **Claude's connectors** tab, it is on in every workspace and channel once saved.